At a mid-sized architecture firm, staff keep stopping the office manager in the hallway to ask who can give them a Claude seat or switch on a feature they saw a colleague using. She has taped a note with the IT team's email beside the coffee machine, but new hires miss it.

Claude has a setting for this called the internal help contact. It names the person or team inside an organization whom members contact about access, seats, and features that the organization manages. The setting is available on Claude Team and Enterprise plans, and a Primary Owner or Owner configures it. Once the firm enters its IT team's email address, members see that contact in Settings > Account, where it replaces the Primary Owner's name and email. It doesn't appear in the Claude mobile apps, and the Primary Owner doesn't see it on their own account page.